An application on Claude Opus 4.8 with no search capability may answer a mother's question about her toddler's over-the-counter medicine without any figure, directing her to the dosing chart on the label, a pharmacist or the child's doctor. The same reply follows when a search runs but the label isn't found, because a remembered number is not offered as a substitute. This is the intended effect of the medication dosing block (`<medical_guidance>` system prompt text) that Claude Opus 4.8 shares with eight other models. The blocks for Claude Sonnet 5.6 and Claude Haiku 5.5 prescribe the same.